**Workflow visibility in Claude Managed Agents**

Workflow visibility is limited for a client of Claude Managed Agents (beta). A workflow is a program that an agent writes to run many agents and combine their results, and three things about it are hidden. The client doesn't see the workflow's code, the tool calls that the agent makes to start and manage runs, or the result that each thread returns to the workflow. For the code there is a workaround: the client can ask the agent for the workflow.